**Agent spawns in interactive Claude Code sessions**

An agent spawn in Claude Code, meaning an agent that gets started during a session, runs in the background by default under two conditions: the session is interactive, and the spawned agent is not a teammate. While such an agent runs, the user can keep working. Teammates fall outside this default, which is stated for interactive sessions only.